While testing a checkout page for an online bookshop, a QA engineer finds that a discount is applied twice. She wants the defect recorded at once, and she also wants to know what else is waiting in the team's queue. Her team uses Linear as its issue tracker, so the Linear plugin for Claude Code covers both needs. The plugin lets users file bugs, track feature requests, update project statuses and query the issue backlog, meaning the issues still waiting to be done, directly from Claude Code. To record the discount defect, she tells Claude, "create a Linear issue for this bug". Questions about the backlog are asked the same way, in plain language inside Claude Code.